A new hire on an escape-room hint bot asks how many output tokens per minute the bot's workspace may use. The workspace's list of limits shows only a request cap that someone set last spring.

The remaining values are inherited from the organization, and Claude Platform's Rate Limits API exposes them in two ways. One is to query the organization endpoint. The other is to call the workspace list endpoint with `include_inherited=true`, which defaults to `false`. In the Python SDK, with Admin API credentials:

```python
client = anthropic.Anthropic()

for entry in client.organization.workspaces.rate_limits.list(
    "wrkspc_01JwQvzr7rXLA5AGx3HKfFUJ",
    include_inherited=True,
):
    for limit in entry.limits:
        print(f"{limit.type}: {limit.value} ({limit.source.type})")
```

A `source` type of `organization` marks an inherited value, which equals `org_limit`. A `source` type of `workspace` marks a stored override, like the request cap from last spring.